Someone without a paid Claude subscription can still use Claude on a computer or a phone, although certain features are reserved for paying plans. Six plan types have access: Free, Pro, Max, Ultra, Team, and Enterprise. That availability across all six applies to Anthropic's Claude desktop app and Claude mobile app alike.